**How umask affects the Claude Managed Agents release archive**

The umask in effect during extraction decides whether the self-hosted Claude Managed Agents binaries stay runnable. At `022` or anything looser, they keep their execute permission for other users. Under a stricter value they lose it, and the server container can't start them. The fix has two parts: set the umask to `022`, then extract the archive a second time.

```bash
umask 022
tar -xzf <archive>.tar.gz && cd <archive>/compose
```

Here `<archive>` is the archive's name without `.tar.gz`.